Smart reports, the Claude feature that describes a team's work with Claude, its cost and its points of friction, start out disabled. Anthropic's announcement of September 10, 2026 said they are in beta on Enterprise plans and remain off until an Owner turns them on. An organization therefore has no smart reports available before its Owner takes that step.